**Thinking modes on Claude Platform**

Thinking means that Claude works through a problem in thinking blocks before writing its answer. Adaptive thinking is the mode in which Claude decides, request by request, whether to think and how much. Extended thinking is the manual mode, in which the developer sets a fixed thinking token budget with `budget_tokens` on each request. Turning off thinking produces an answer with no up-front thinking, and this option exists only on the Claude models that allow it.